**`react` and `edit_message` in the Claude Code Telegram plugin**

`react` and `edit_message` are the two tools that Anthropic's Telegram plugin exposes alongside `reply`. `react` adds an emoji reaction to a message identified by ID and accepts only Telegram's fixed whitelist (👍 👎 ❤ 🔥 👀 and others). `edit_message` edits a message that the bot previously sent and works only on the bot's own messages, which suits progress updates from "working…" to a result. Inbound messages also trigger a typing indicator automatically while the assistant works on a response.